**The deprecated `id` field of `ExternalKeyDeleteResponse`**

`id` is a string field of `ExternalKeyDeleteResponse`, the object that the Claude API returns when an external key config is deleted through the beta External Keys endpoints. It holds the ID of the deleted External Key and is deprecated. The deprecation note reads: "Use `external_key_id` instead; `id` always has the same value."

```
external_key_id: string
id: string   (deprecated)
```